Someone at a moving company uploaded last year's inventory spreadsheet by mistake, and thousands of quote letters are now queued against the wrong items. Shutting down the Java process is the operator's first instinct, but the job was submitted to the Message Batches API, which works through Messages API requests asynchronously, and it has a call for stopping a batch.

In the Claude Java SDK, `client.messages().batches().cancel(...)` takes the batch ID, the value that `batch.id()` returns on the `MessageBatch` from the create call. It hands back another `MessageBatch`, representing the batch being canceled.

```java
import com.anthropic.models.messages.batches.MessageBatch;

MessageBatch canceled = client.messages().batches().cancel(batch.id());
System.out.println(canceled.processingStatus()); // canceling
```

The returned object reports `canceling` as its processing status. Code that later reads per-request results can spot canceled requests with `response.result().canceled()` and should match them to letters by `customId()`, because results arrive in any order.